Zoom's Probe SDK is "suitable as a lightweight preflight page before auth-sensitive flows," according to the probe-sdk skill reference in the partner-built Zoom plugin for Claude (GitHub repository anthropics/knowledge-work-plugins). The reference gives one reason for this: no OAuth credentials are required. A preflight page in this sense is a diagnostic step that comes ahead of the parts of an app where authentication matters.